A maker of premium espresso machines has manuals, descaling guides and warranty terms spread across a large knowledge base. Agents put customers on hold to cross-check them, and the replies sound formal from one agent and jokey from the next. The developer has been asked whether automation would help.

Two indicators in Anthropic's customer support agent guide point toward an LLM such as Claude. One is the need for quick information synthesis: Claude can quickly retrieve, process and combine information from vast knowledge bases, while human agents might need time to research or consult multiple sources. The other is a consistent brand voice: Claude can be instructed to represent a brand's tone and values consistently, while human agents might vary in communication style.

In practice, the developer gets the product material into Claude's context and writes instructions that describe the brand's tone and values.